**Q: A failed run on a cheap Claude model only wastes a few cheap tokens, right? So failures barely matter for cost.**

They matter most. A failed task on the Claude Platform is paid for in three layers: the tokens of the attempt that failed, the tokens of the retry, and whatever the failure costs downstream. For that reason, the tasks a cheaper model gets wrong decide its real bill.

Moving all traffic to a frontier model isn't the only fix. Multimodel strategies, architectures that bring in a second model (Anthropic measured two shapes, an advisor and an orchestrator), exist for this situation. They spend frontier intelligence on the hard tail of the workload, where the failures and the spend concentrate, and avoid paying frontier rates for the remaining tasks.